**Questions and answers on tres-invoice-bill-matching**

*What requests is the skill meant to respond to?*
This skill, from the TRES Finance plugin for Claude Code, is meant to start when a user wants to match, link, close, reconcile or sync an invoice or bill against a blockchain transaction. "what bill does this tx pay" and "set up this tx as AP" are among its trigger phrases, as are "match AP/AR" and "match this invoice to a transaction". AP and AR stand for accounts payable and accounts receivable, and the skill should trigger only where the intent to match or close them is explicit.

*Can it explain a transaction or import one?*
Its description assigns those jobs to other TRES skills. General transaction explanations belong to tres-tx-story, and ingesting an explorer link into the ledger belongs to tres-explorer-tx-to-ledger. Setting up the connection to an ERP (enterprise resource planning system) is left to tres-settings-management.

*How do the supported ERPs appear in the TRES API?*
The `integratedApp` field holds `NETSUITE` for NetSuite, `XERO` for Xero and `QUICKBOOKS` for QuickBooks Online. For a value outside these three, `introspect("IntegrationsQueryNode")` confirms the enum, the field's list of allowed values.

*What happens when a GraphQL call is rejected?*
The skill warns that field names, enum values and argument shapes can drift. If a query or mutation (an operation that changes data) returns "unknown field" or "invalid enum", Claude is instructed not to guess. It should call `introspect(<TypeName>)` or `build_query(<operationName>)` and adjust the call accordingly.